A deferred server tool, one left waiting because Claude called it in parallel with a client tool, runs once the Claude API receives your client `tool_result` blocks. The API attaches those results to the still-open assistant turn, executes the server tool, and lets Claude continue. When Claude called the server tool directly, the next response opens with the result block that answers the earlier response's `server_tool_use` `id`. Newly generated content and a fresh `stop_reason` follow.